**Briefing: Keeping a Zoom Phone Integration Current**

**Scope.** This briefing covers the closing stages and the maintenance guidance in the phone skill of the partner-built Zoom plugin, which lives in Anthropic's knowledge-work-plugins GitHub repository.

**Where maintenance fits.** The skill's lifecycle for a Zoom Phone integration has seven stages: Provision, Authorize, Initialize UI, Engage, Persist, Post-call and Operate. Post-call, the sixth, is where call notes or disposition get saved, together with optional recording or voicemail links. Operate, the seventh, consists of tracking deprecations and applying endpoint and event mapping updates.

**What the backend touches.** In the skill's architecture, the backend API layer has two connections. It reaches the Zoom Phone REST APIs for call history, call handling and contacts, and it has a webhook endpoint for `phone.*` events. A separate flow of events comes from Smart Embed, the Zoom Phone iframe in the interface.

**Version drift strategy.** The skill lists four practices under this name:

- Inbound payloads are normalized in one adapter layer.
- Endpoint constants are kept centralized by version target.
- Optional payload fields are placed behind feature flags.
- Event handlers tolerate added fields and enum expansion, meaning new values in an enumerated field.

The last practice applies to both kinds of handler, those for webhooks and those for Smart Embed events.